**Q: First PR to the Anthropic TypeScript SDK. Any conventions for tests?**

The CLAUDE.md of `anthropic-sdk-typescript` sets out three. First, reuse SDK internals in tests. `_iterSSEMessages` is the example it names, and it says not to write a second SSE parser.

Second, choose the tool by the kind of case: `test.each` for cases that differ only in input, and snapshots for large expected values.

Third, header changes have their own requirement. If you add a new header merge rule, it needs a case in `tests/buildHeaders.test.ts` for each `HeadersLike` shape, so a case for a single shape doesn't meet the rule.